**Every model in a budgeted session must have a price**

Giving a budget to a session on a self-hosted Claude Managed Agents server is impossible while any model of that session is unpriced. The case to check is an ID that an operator added or mapped and that doesn't begin with the ID of a known model. To price such an ID, here `acme-sonnet`, add it to the settings file:

```yaml
pricing:
  models:
    acme-sonnet:
      input: "3"
      output: "15"
```

This block is the `pricing.models` setting, and its quoted values are US dollars per million tokens.